**Null `category` and `explanation` on a refusal**

`category` and `explanation` are fields that come with a Claude API refusal, which is a 200 response whose `stop_reason` is `refusal`. Both fields are `null` when the refusal maps to no named category. Sending the request again does not fill them in. Code therefore shouldn't rely on either field to detect a refusal. It should branch on `stop_reason`, and the application should display a message that it wrote itself.